**Q: A colleague told me the amendment-history summary will call out oddities, like an amendment that edits a clause someone already deleted. Does the skill really look for that?**

It does. The Mode 1 summary of the amendment-history skill, in the commercial-legal plugin of Anthropic's claude-for-legal repository, includes a part called "Watch items" for anything that looks inconsistent across the base agreement and its amendments. The skill's examples are:

- an amendment modifying a provision that was already deleted
- contradictory language between amendments
- a party name that changed without a formal assignment
- a provision whose section number shifted across documents

Claude is told to include section references on every flag, so each one points to the place in the documents where it arises.